`OutputConfig.Effort` is where the effort level of a Claude API request lives in the C# SDK. The request has no top-level effort property, so the value is nested inside an `OutputConfig` object that is assigned to the request's `OutputConfig` property. The levels are `Effort.Low`, `Effort.Medium`, `Effort.High` and `Effort.Max`.

```csharp
OutputConfig = new OutputConfig { Effort = Effort.High },
```